**A repository's token script won't run in a freshly cloned folder**

Yuki cloned a service repository into `~/work`, a folder she trusted in Claude Code long ago. The repository's committed settings register a private plugin catalog with a token script, but her scripted `-p` run never executes it.

The script is a `headersHelper` on a marketplace `url` source: a command whose JSON output becomes HTTP headers. When it is declared in a project's `.claude/settings.json` or `.claude/settings.local.json`, Claude Code runs it only after the user accepts the workspace trust dialog for that folder itself. Two things in Yuki's setup don't qualify. Trust granted to a parent folder such as `~/work` doesn't count, and neither does a `-p` or SDK session.

She needs to start an interactive Claude Code session in the repository's own folder and accept the trust dialog there.